**The variant manifest contract**

The variant manifest is one of the handoff contracts in Anthropic's claude-for-manufacturing plugin, published in the GitHub repository anthropics/claude-plugins-official. A handoff contract defines the shape of data that one skill emits and another consumes. Here the emitter is `design-space-explore` and the consumer is `trade-study-report`. The contract stands at version 4. It is not part of any of the plugin's numbered chains, although the pairing is the same producer-consumer relationship that `breakdown-diagnosis` has with `daily-production-report` in Chain 4.